**Q: A thread in my Cowork project opened a pull request, and later it pushed another commit after a review comment. I didn't ask for that. Is it a bug?**

No, threads are designed to do this. When your organization deploys Claude Desktop with its own model provider, has turned on the project coordinator, and has set up the GitHub connector, a project thread follows the pull requests that it opened. Claude goes on with the work in that thread when a reviewer comments, a check fails, or the pull request is merged or closed. This happens while Claude Desktop is open. Whether Claude asks before pushing depends on the thread's permission mode: if the mode lets it, Claude can push changes without asking you first.